One pass of commands is not enough if the tunnel stack of a Claude Enterprise MCP tunnel is installed in several places. Stop the stack on each install, and later delete credentials on each, switching to that install's cluster context, name and directory every time. For Docker Compose, the right location is the install's deployment directory. For Helm, swap in the install's own name wherever it differs from the default that the commands use with `values.yaml`, which is `mcp-tunnel`.